**Environment or code: where platform settings live in the Anthropic C# SDK**

Several platform clients in the Anthropic C# SDK let a developer choose between configuring from the environment and passing values in code. The mechanism varies by client, and two patterns appear.

The first pattern is a `FromEnv()` method that supplies credentials. `AnthropicBedrockClient` follows it. This client, from the `Anthropic.Bedrock` NuGet package, calls the `InvokeModel` API on Amazon Bedrock's `bedrock-runtime` endpoint, and it accepts `AnthropicBedrockCredentialsHelper.FromEnv()` or explicit credentials. `AnthropicFoundryClient`, which reaches Claude through Microsoft Foundry from the `Anthropic.Foundry` package, offers the same choice with its own class: `DefaultAnthropicFoundryCredentials.FromEnv()` or explicit credentials.

The second pattern is a named environment variable for a workspace ID, and it applies to two clients that are both in beta. For Claude Platform on AWS, `AnthropicAwsClient` uses `ANTHROPIC_AWS_WORKSPACE_ID`, and the in-code alternative is `WorkspaceId` set directly on the client. For `AnthropicGoogleCloudClient` the variable is `ANTHROPIC_GOOGLE_CLOUD_WORKSPACE_ID`, and the in-code alternative sits one level away, as `WorkspaceId` on an optional `GoogleCloudClientOptions` value.

On Google Cloud, the offering has to be identified first. `AnthropicGoogleCloudClient` and its package, `Anthropic.GoogleCloud`, belong to Claude Models on Google Cloud (Anthropic managed). An application that uses Claude Models on Google Cloud (Google managed) installs `Anthropic.Vertex` instead.